**`GetWebIdentityToken` requires a regional STS endpoint**

AWS STS `GetWebIdentityToken`, the API that issues identity tokens for Workload Identity Federation with the Claude API, is available only on regional STS endpoints. A client that reports the operation as nonexistent should be pinned to a region such as `us-east-1`. The installed AWS SDK version must also include the API. In Python with `boto3`, the region is set when the client is created:

```python
sts = boto3.client("sts", region_name="us-east-1")
```